**Finding a subagent's transcript from a hook in the Python Agent SDK**

To learn which subagent is stopping and where its transcript file lives, handle the `SubagentStop` hook event in the Claude Agent SDK for Python. The path arrives as `agent_transcript_path`, the subagent's unique identifier as `agent_id`, and its type as `agent_type`. These keys are required, as are `stop_hook_active` and `hook_event_name`, which is always `"SubagentStop"`. The type that defines this input is `SubagentStopHookInput`, a subclass of `BaseHookInput`.

```python
from typing import Any
from claude_agent_sdk import HookContext

async def on_subagent_stop(
    input_data: dict[str, Any], tool_use_id: str | None, context: HookContext
) -> dict[str, Any]:
    print(input_data["agent_id"], input_data["agent_type"])
    print(input_data["agent_transcript_path"])
    return {}
```